Claude for Excel is an add-in that places Claude inside Microsoft Excel as part of the spreadsheet workflow. With a workbook open, a user can ask Claude questions about it, change assumptions while formula relationships are preserved, debug errors, and build a model or populate one. All of this work happens in Excel, so the user does not have to switch to another application. The add-in is generally available on the Pro, Max, Team, and Enterprise plans.